A skill for Claude contains instructions, scripts, templates and assets. A Model Context Protocol (MCP) server contains tools, resources and prompts. Anthropic lists these contents in its article "Extending Claude's capabilities with skills and MCP servers" (December 19, 2025), where skills are characterized as procedural knowledge that teaches Claude how to do something and MCP as tool connectivity that gives Claude access to something.